Sam is designing a support tool for an appliance maker and keeps going back and forth on how files should reach the Claude API. There are manuals published online, a big internal wiring guide that agents consult constantly, and one-off photos from customers.

Three questions, asked in order, settle each case:

1. Does the image or PDF have a public URL? Send it by URL. The published manuals stop here.
2. If not, is the file large, or does it go in many requests? Upload it once with the Files API, which returns a file ID, and send that ID. This covers the wiring guide.
3. Otherwise, send the file as base64, meaning the file written as text inside the request. A small customer photo used once belongs here.

The chosen method goes in the `source` field of the image or document block.